Plain text documents are the Claude API citations type intended for simple text and prose. The developer doesn't divide the text: the API chunks it into sentences automatically, and those sentences become the pieces that Claude can cite. Each citation gives its position as character indices that are 0-indexed, so the document's first character is at position 0. With the text "The grass is green. The sky is blue.", a citation of the first sentence runs from character 0 to an exclusive end of 20.